**Prefix check test: the five steps**

A prefix check test shows whether your code's handling of a Claude API conversation invalidates thinking blocks by changing what precedes them. To build one that is able to fail:

1. From your own code, send the `thinking-binding-controls-2026-08-01` beta header and `prefix_mismatch_behavior: "drop_block"` on each request, to a model with preserved thinking such as `claude-opus-5-6`.
2. Confirm that the first response has a `thinking` block.
3. Fail only on `input_transformations` entries with the reason `prefix_binding_mismatch`.
4. Change something on purpose.
5. Verify that `input_transformations` lists the thinking blocks that sit after the change.